**Q: If my agent breaks something inside its sandbox, whose job was it to lock that sandbox down, mine or Anthropic's?**

That depends on where the agent's tools run. Claude Managed Agents (beta) gives you two choices for the sandbox, the place where the agent's tools execute. With a cloud environment, Anthropic secures the sandbox. With a self-hosted sandbox, you secure it, and that covers two separate duties: isolating it and hardening it. The recommended choice is a cloud environment unless the tools must run on infrastructure you control. A cloud environment still leaves settings for you to choose, such as which hosts the sandbox can reach.